# Questions and Answers on Conversation Endpoints in Zoom Revenue Accelerator

These answers cover non-deprecated endpoints in the Conversations tag of the Zoom Revenue Accelerator API, as inventoried by the partner-built Zoom plugin for Claude.

**How is a conversation's host changed?**
A PATCH request to `/zra/conversations/{conversationId}/update_host` updates the host ID of that conversation.

**Which endpoints are addressed by user?**
Two paths in the tag contain `{userId}`. GET `/zra/users/{userId}/conversations/playlists` (`getUserPlaylists`) returns a user's playlist. POST `/zra/users/{userId}/conversations` (`addConversationByRecord`) adds a conversation from a meeting record URL or a meeting UUID.

**Is there another way to add a conversation?**
Yes. POST `/zra/conversations` (`AddConversationByFileIdOrDownloadUrl`) adds one from a file ID or a download URL.

**Where do scorecards, interactions and content analysis come from?**
Each has a GET endpoint beneath `/zra/conversations/{conversationId}/`. The `scorecards` path is `getConversationScorecardsById`, the `interactions` path is `getConversationInteraction`, and the `content_analysis` path is `getConversationContentAnalysisById`.

**Can a comment be edited after it is added?**
It can, with PATCH on `/zra/conversations/{conversationId}/comments/{commentId}`, and DELETE on that same path removes it. Adding a comment uses POST on `/zra/conversations/{conversationId}/comments`, where GET reads the conversation's comments.

**Does the tag include file uploads?**
Three upload endpoints belong to it. POST `/zra/files` (`UploadZraFile`) uploads a file. Multipart uploads have two endpoints of their own: POST `/zra/files/multipart` uploads a multipart file, and POST `/zra/files/multipart/upload_events` (`InitiateAndCompleteAMultipartUpload`) both initiates and completes a multipart upload.